**What exactly is `ant`? A coworker keeps saying "just run it through ant" when we talk about Claude Platform.**

Your coworker means the Anthropic CLI, the command-line tool for Claude Platform, whose command name is `ant`. Every API resource is exposed in it as a subcommand, so a resource you can reach through the API also has a terminal counterpart. Two commands show the range. `ant apply` keeps agents, environments, skills, memory stores, vaults and deployments as version-controlled files, and it is the recommended way to do that. `ant beta:sessions connect` opens an interactive viewer on a session, including a prompt to allow or deny tool calls. The CLI quickstart on platform.claude.com covers installation, authentication, command structure and sending a first request.